An engineer maintains a ticket-summarizing tool that customers deploy in different clouds. His config file has a separate model-name entry for each hosting option, and he wonders how many of those entries really differ for Claude Opus 4.8.

Five platforms share one model ID, the string that tells the platform which model should answer a request. For Claude Opus 4.8 the ID is `claude-opus-4-8` on:

- the Claude API
- Microsoft Foundry
- Claude Platform on AWS
- Claude Models on Google Cloud (Google managed)
- Claude Models on Google Cloud (Anthropic managed)

He can use a single constant for all five. Amazon Bedrock is the exception and needs its own entries: `anthropic.claude-opus-4-8` on Amazon Bedrock and `global.anthropic.claude-opus-4-8` on Amazon Bedrock (bedrock-runtime). Claude Platform on AWS belongs with the unprefixed group even though it has AWS in its name.